`tool()` is the TypeScript Agent SDK function that creates a type-safe MCP (Model Context Protocol) tool definition for use with SDK MCP servers. It takes four required positional arguments, `name`, `description`, `inputSchema` and `handler`, followed by an optional `extras` object. The return value is an `SdkMcpToolDefinition<Schema>`.

```typescript
function tool<Schema extends AnyZodRawShape>(
  name: string,
  description: string,
  inputSchema: Schema,
  handler: (args: InferShape<Schema>, extra: unknown) => Promise<CallToolResult>,
  extras?: { annotations?: ToolAnnotations; searchHint?: string; alwaysLoad?: boolean }
): SdkMcpToolDefinition<Schema>;
```